Taking `acme/web` away from a Claude Tag Bundle starts with a check: find out whether access would remain, such as through another Bundle. Then send the list that contained it, minus that entry, for example `repositories=["acme-labs/*", "acme/api"]` in the Python SDK. Sending an empty list removes all entries at once. The operation is the repositories update of the Claude Tag API, in beta and available only to Claude Enterprise organizations.